An owner of a Claude API workload who is weighing latency against spending gets two options to look at, not one winner. The first is the best setup that costs no more than the workload does today; the second is the best that stays within the cost limit per task. The figures shown beside them do not come from the stages that selected them. They come from re-running both setups in a fresh pass over the eval, the seventh and final stage of the measured search.